Lighthouse, Carta Healthcare's Claude-powered platform for clinical registry abstraction, produced immediate results at one large health system abstracting over 22,000 surgical cases annually across 14 hospitals, according to Anthropic's case study. Time per routine case dropped from 30 minutes to 15-22 minutes. Complex cases, which used to take five or six hours, dropped to 90 minutes. Annual time savings reached between 3,667 and 6,050 hours, with Inter-rater Reliability, a measure of data quality, consistently at 99%.